**My deploy command should accept only dev, staging or prod. I was going to pipe the argument through grep before deploying. Is that how plugin-dev suggests doing it?**

Yes, the input validation example in the plugin-dev plugin's command-development reference for Claude Code does exactly that. It echoes the first argument, `$1`, into `grep -E` with a pattern that matches only the three allowed environments, and prints `INVALID` when nothing matches. A `$IF` block in the prompt then either deploys or reports the invalid environment together with the allowed values.

```markdown
---
description: Deploy to environment with validation
argument-hint: [environment]
---

Validate environment: !`echo "$1" | grep -E "^(dev|staging|prod)$" || echo "INVALID"`

$IF($1 in [dev, staging, prod],
  Deploy to $1 environment using validated configuration,
  ERROR: Invalid environment '$1'. Must be one of: dev, staging, prod
)
```